**How to port rate-limit tracking to the Claude API when using the OpenAI SDK**

Code that reads OpenAI's rate-limit headers directly needs two name changes when an OpenAI SDK client is pointed at `https://api.anthropic.com/v1/`. That base URL reaches the Claude API's OpenAI SDK compatibility layer, which is meant chiefly for testing and comparing Claude models. The limits themselves are Anthropic's standard limits for the `/v1/messages` endpoint.

1. Find the code that reads the request ceiling. The header `x-ratelimit-limit-requests` is not returned. Read `x-ratelimit-requests`, which holds the request limit.
2. Make the matching change for the token ceiling. The layer omits `x-ratelimit-limit-tokens` and reports the token limit in `x-ratelimit-tokens`.
3. Leave the remaining-capacity logic as it is. Both `x-ratelimit-remaining-requests` and `x-ratelimit-remaining-tokens` are fully supported under their OpenAI names.
4. Keep the reset logic too, since `x-ratelimit-reset-requests` and `x-ratelimit-reset-tokens` are fully supported.
5. Continue to read `retry-after`, which is also fully supported.
6. Check how the code reacts to failures. Errors come back in a format consistent with the OpenAI API, but the detailed message text is not equivalent. Any branch that matches a phrase from an OpenAI error message should be removed, and the message kept for logging and debugging only.

The two renames follow one pattern: the `limit-` segment drops out of the header name. A lookup table in Python captures both:

```python
RENAMED_HEADERS = {
    "x-ratelimit-limit-requests": "x-ratelimit-requests",
    "x-ratelimit-limit-tokens": "x-ratelimit-tokens",
}
```